A developer on a banking support team tried several speedups one at a time on a Claude API agent. Each looked good alone, and now he wants to ship them all together. The Claude Cookbook's latency optimization guide (November 2, 2026) held five levers back for combined testing, because their interactions weren't yet clear:

- Prefetch, a loop option applied when building the first user turn, cut task time on the baseline but slowed the first token.
- Bigger pages, an option on the agent's tools, cut task time but was measured only on the baseline.
- Model choice: smaller models wrote faster but sometimes wrote more.
- Effort: lower effort was faster, with accuracy costs that varied by model.
- Fast mode was much faster on Opus 5.5 but twice the price.

He should do likewise and run the combinations against his eval, recording accuracy, first-token time, task time and cost.